**Q: Where's the button to start a voice call in Claude Code? And how do I hang up?**

It depends on the device. Voice calls in Claude Code are in beta on Pro, Max, Ultra, and Team plans.

In Claude Desktop or at claude.ai/code, open a Claude Code session and click "Talk to Claude" in the prompt box. Start speaking, and click "End call" when you're finished.

On Claude Mobile (iOS and Android), open a cloud session and tap the voice mode icon, which is a sound wave symbol. Tapping the X ends the call. If that icon is absent from a cloud session on your phone, update the app.